How little can a volunteer spend to find out whether Claude can turn a community garden's scattered emails into a weekly watering schedule? The garden's treasurer wants a number before approving anything.

The number is $5 USD, which is the minimum credit purchase for the Claude API. The volunteer opens the Claude Console, goes to the Billing page at `platform.claude.com/spending/billing`, and buys credits there. A standard account can pay with a major credit card, and all payments are in USD.

Buying credits is a normal first step because the Claude API has no free tier or self-serve trial, and a new account holds no free credits. If the volunteer had a Claude Max, Ultra, or Team plan, claiming that plan's monthly API credits would be another way to begin.